Every time someone at Priya's logistics company opened a new Slack channel, she had to add the same plugin again so that @Claude could use it there. @Claude is the agent that responds when tagged in a connected chat surface, backed by remote Claude Code sessions. Priya had been attaching the plugin to each channel's agent scope, and the copies needed constant manual upkeep.

The `config-guide` skill in Anthropic's claude-tag-troubleshoot plugin, a Claude Code plugin for setting up and debugging @Claude, recommends putting plugins on identity profiles rather than directly on agent scopes. A profile bound at org scope makes the plugin available everywhere in one step. Attaching it per agent scope means re-adding it for every new channel and keeping all of them in sync by hand. Priya's fix is to move the plugin onto an identity profile and bind that profile at org scope.